**Something odd happened in my Amazon Bedrock agent session. My custom tool was still running, and a result for that call appeared in the stream that my code never sent. Should I send the real result when it finishes?**

No, that call is over. In Managed Agents on Amazon Bedrock (beta Claude API), the server can close a custom tool call before the client answers it, for example at an interrupt. The sign is what you saw: a result for the custom tool use event's id, not sent by your client, appears on the thread that made the call.

From then on, don't start the tool if it hasn't begun, stop it if it is running, and send nothing more for that id. This applies whether or not the event carried `evaluated_permission`.